**A passphrase prompt during the MCP tunnel key comparison**

Being asked for a passphrase while comparing `tls.key` with `tls.crt` means the certificate for your Claude Enterprise MCP tunnel hasn't passed, because `key matches` must appear without a prompt. It also fails if `openssl verify` doesn't print `tls.crt: OK`, or if the subjectAltName's `DNS:` entries show neither every route's hostname nor the tunnel domain's wildcard. Review the CA and server certificates against the certificate requirements, then issue a new server certificate that clears the whole server certificate check.